# Worked example: getting Claude to call a code-reviewer subagent (Python Agent SDK)

A developer defines a `code-reviewer` subagent in the Python Claude Agent SDK. Its description reads "Reviewer" and the prompt says "Check the authentication module". Claude does the review itself and never delegates. Two changes address this:

```python
import asyncio
from claude_agent_sdk import query, ClaudeAgentOptions, AgentDefinition


async def main():
    async for message in query(
        prompt="Use the code-reviewer agent to check the authentication module",
        options=ClaudeAgentOptions(
            allowed_tools=["Read", "Grep", "Glob", "Agent"],
            agents={
                "code-reviewer": AgentDefinition(
                    description="Use when asked to review existing code for bugs without changing it",
                    prompt="You review code and report problems.",
                    tools=["Read", "Grep", "Glob"],
                )
            },
        ),
    ):
        if hasattr(message, "result"):
            print(message.result)


asyncio.run(main())
```

First, the prompt now mentions the subagent by name, which is explicit prompting. Second, the `description` states exactly when to use the subagent, so Claude can match tasks to it.

The system prompt can also be a factor. If a query uses the `claude_code` system prompt preset and runs Claude Opus 5, Claude Code inserts a line instructing Claude to leave the Agent tool alone unless asked to call it. The Agent tool, which is how Claude invokes subagents, is still available under that preset, so a prompt can ask for the subagent.

Suppose the project also has a markdown agent file in `.claude/agents/` whose name is `code-reviewer`. The programmatic definition wins, because `agents` passed to `query()` override a filesystem agent with the same name. Edits to that file would seem not to load for as long as the code defines the name.